# How to test whether a Security posture attestation still counts (Go)

In the Compliance API's Security posture response, a control's `attestation` object records a person's verdict on that control. Its presence does not show that the verdict is in effect. These steps decide that in Go.

**1. Decode `state` as nullable.** A JSON `null` is meaningful: it equals `in_force` and appears only on manual controls.

```go
type Attestation struct {
	State      *string `json:"state"`
	AttestedAt string  `json:"attested_at"`
}

func inEffect(a *Attestation) bool {
	if a == nil {
		return false // nothing shown; some attestations are omitted
	}
	return a.State == nil || *a.State == "in_force"
}
```

**2. Allow two values and reject the rest.** `review_due`, `setting_changed`, `check_passing` and any unknown state all mean not in effect.

**3. Skip date arithmetic.** An attestation stops applying at 00:00 UTC on its end date, but the response carries no end date, so `state` decides. A saved end date is the `review_date` of the attestation activity. On an automatic control, the attestation is also out of effect while the value that the check reads differs from the one it was saved on.

**4. Log the state as the first reason, not the only one.** One value is returned, in this order of precedence:

1. `check_passing`: the check passes, leaving no risk to accept.
2. `setting_changed`: the check fails on a value other than the accepted one, or the accepted risk was already recorded as ended.
3. `review_due`: the end date has come.

**5. Expect unattested results beside a visible object.** When `inEffect` is false for a non-nil attestation, `status` and `rating` are what the control would have with no attestation. Only kinds that the response shows appear this way. An out-of-effect attestation of an omitted kind, such as Failed, stays `null`.